If a request that ran on Claude Opus 4.6, 4.5 or 4.1 starts returning a 400 error on Claude Opus 5.6, leftover sampling settings are one thing to search for. Claude Opus 5.6 rejects them, and the requirement to omit them holds for every starting model, Opus or Sonnet. The fix is to drop the fields from the Messages API request entirely. The three names to remove are `temperature`, `top_p` and `top_k`.